**Go worker returns `ErrSessionMemoryNoToken`**

*Managed Agents, self-hosted, Go SDK. I assumed the environment key was bad and rotated it. Same error, work item still fails.*

The missing credential is a different one. That error, logged as `the work item carried no sessions token`, means the per-session `secret` never got to the worker. Two things cause it: your spawn script (the one that launches a sandbox for a claimed work item) didn't pass the secret along, or memory on self-hosted environments isn't enabled for your organization.

Start by forwarding `ANTHROPIC_WORK_SECRET` into the sandbox. Should an in-process worker, meaning one that polls and runs work in a single process, still log the message, contact support.